An instruction written to work around an older model's weakness, such as one forcing refactors to stay within a single file, may turn into overhead after a newer model copes without it. A major model release is therefore a good time to reread and prune the CLAUDE.md files that Claude Code loads. The written conventions also have to follow the code as it changes, which is the reason to put CLAUDE.md edits through pull request review as you would other documentation.